While tidying the constants file of a newsroom fact-checking tool, a new hire finds a dated string that nobody has commented: `managed-agents-2026-04-01`. It looks like a leftover from an old experiment, and he is about to delete it.

The string should stay. It is a beta header value. On Claude Platform, beta headers open access to experimental features and new model capabilities before those become part of the standard API. This particular one is the required header for Claude Managed Agents, which the tool uses to store its fact-checker as an agent: a reusable, versioned configuration that bundles a model, system prompt, tools, MCP servers and skills. Agent configurations are in beta on every model, so the tool needs the header whichever Claude model the agent names.

A useful fix is a comment beside the constant saying that it is the beta header Managed Agents requires.